Prompt caching optimization of existing Claude API code opens with two steps. The first is to find where `system`, `tools` and `messages` are constructed and to identify every input that flows into them. The second is to classify each of those inputs by stability: it never changes, it changes per session, it changes per turn, or it changes per request. The class determines where the input belongs in the rendered prompt.